An idea for a task can arrive outside working hours, when a phone is the device at hand. Passing that task to Claude from the phone is possible by running Claude Cowork in the cloud. Two conditions apply: the cloud option is a beta capability, and the user's plan has to be one of the eligible ones, so it is not offered to every Cowork user.